# Troubleshooting Claude Tag: Claude seems absent or forgetful in Slack

These entries cover Claude Tag, which is Claude working in Slack channels.

**New channel messages get no response.** After a while without posting in a channel, Claude may stop reading new messages there, apart from threads it already takes part in. Mention `@Claude` to bring it back. This happens only in channels set to **Respond automatically** that aren't attached to on-call.

**Claude no longer knows what it was doing at the channel's top level.** Messages outside any thread go to the channel's own session, which Claude periodically swaps for a fresh one. A swap follows about an hour of inactivity in the channel and its threads, or a change to the channel's configuration since the session started. A session about a day old is also replaced, once the channel and the threads it's working in have gone quiet. The times are approximate and can change. Channel memory and channel history stay intact, and only the previous session's in-progress work drops away.

**Claude missed something earlier in a long thread.** A session reads its own thread and its channel. When you mention `@Claude` partway into an existing thread, however, it receives a window of the messages instead of all of them, and replies from other bots are filtered out. Restate anything critical.

**A thread's session got stuck and failed.** The replacement session starts when the next message arrives in the thread, so post a reply.

**You want a clean session now.** Send this in the thread:

```
@Claude !restart
```

Claude archives the current session right away and starts a fresh one that rereads the thread.

**The thread's session was deleted**, for example by a retention policy or through the Compliance API. A new session begins when someone mentions Claude in that thread.